**Why does everyone put `human_review` in the EFS attach request? I only want to change where the data is stored.**

Because Enterprise Frontier Safeguards (EFS, beta) needs Anthropic Human Review off, and in the Admin API attaching your bucket doesn't turn it off by itself. Send both settings in the same workspace update. This is the `inference_data_privacy` value in Python:

```python
inference_data_privacy = {
    "safeguards_storage": {
        "type": "external",
        "external_storage_id": "estrg_01SDCCSbTxrXDpWc1phhtcfK",
    },
    "human_review": {"type": "disabled"},
}
```

The first key points the workspace's Sealed Safety Data at your customer-owned bucket, and the second disables Anthropic's review. If review is on, the attach can fail with the error code `human_review_on_with_external_storage`. Plan for the staffing side too: with review disabled, your own team reviews the workspace's Safety Cases.